**Status of `await`-style elicitation under SEP-2322**

In-line `await`-style elicitation, where a Model Context Protocol (MCP) tool waits inside the call for the client to supply more information, is still permitted under proposal SEP-2322, created 2026-02-03. SDKs MAY keep supporting it for existing tools and for backwards compatibility. They SHOULD, however, mark the pattern as legacy/deprecated. These rules reflect the design as accepted in a Final proposal, and the current MCP specification holds the authoritative requirements.